**Where each half of an MCP connection goes in a Python session update**

Attaching an MCP server to a Claude Managed Agents session (beta) involves two entries in two arrays. The server's name and URL go in `mcp_servers`; an `mcp_toolset` entry carrying the same name goes in `tools`, here beside `agent_toolset_20260401`. Anything left out of a supplied array is dropped, and the call needs an `idle` session without open workflow runs. The Python SDK method is `client.beta.sessions.update`:

```python
agent = {
    "mcp_servers": [
        {"type": "url", "name": "linear", "url": "https://mcp.linear.app/sse"}
    ],
    "tools": [
        {"type": "agent_toolset_20260401"},
        {"type": "mcp_toolset", "mcp_server_name": "linear"},
    ],
}
client.beta.sessions.update(session.id, agent=agent)
```